Only one caller can send requests to an address like `https://docs.abc123.tunnel.anthropic.com/mcp`, and that caller is Claude. Opening the URL in a browser tab or requesting it with `curl` therefore isn't a valid check of the route behind it. The address sits on the tunnel domain of a Claude Enterprise MCP tunnel, which carries requests from Claude to a private Model Context Protocol (MCP) server inside your network. Testing such a tunnel means using its connector from Claude, for instance by making a tool call.